The email-sequence skill, found in the Marketing plugin of Anthropic's knowledge-work-plugins repository, asks the user to pick a sequence type from a list of eight. The options are onboarding, lead nurture, re-engagement, product launch, event follow-up, upgrade/upsell, win-back and educational drip. Sequence type is the first of the inputs that the skill tells Claude to gather before it designs and drafts the series of emails.